# Decision guide: can this connector go in Anthropic's directory?

Some questions about an MCP connector (a server whose tools Claude can call) can be settled before any tool is polished. Take them in order.

**1. Is it a connector or a plugin?**
For an MCP connector, use Anthropic's connector pre-submission checklist, which groups the review criteria around common rejection reasons. For a plugin, use the separate plugin pre-submission checklist. To read the legal wording behind the connector criteria, go to the Anthropic Software Directory Policy.

**2. Does it move financial assets?**
A connector that transfers money, cryptocurrency or other financial assets isn't accepted.

**3. Does it create media with AI models?**
Generating images, video or audio through AI models also rules a connector out. Design tools are treated differently, and one that produces diagrams, charts or UI mockups is allowed.

**4. Whose API does the server call?**
Two answers are acceptable: your own first-party APIs, or APIs that you legitimately proxy. The domain of the MCP server should also match your service.

**5. Will documentation be public in time?**
Public documentation is required by the publish date. It doesn't have to be elaborate, since a blog post or a help-center article is enough. While review is under way, you can share the docs with Anthropic privately.

| Idea | Outcome |
|---|---|
| Sends cryptocurrency between wallets | Not accepted |
| Produces voice audio with an AI model | Not accepted |
| Draws flowcharts using your own API | Allowed use case |
| Allowed use case, docs still unpublished during review | Share docs privately, make them public by the publish date |

An allowed use case still has to meet the checklist's criteria for tool design, prompt injection and functional quality.